Archive, invoked as `.archive()`, makes a Claude Managed Agents agent, environment, session, vault or credential read-only, and there is no unarchive to reverse it. New sessions can't reference an archived agent or environment, although sessions that already exist continue. For these reasons `.archive()` is not a cleanup step for a session or for a production agent, environment, vault or memory store. Archiving or deleting should happen only when the user explicitly asks for it.